**Recognizing the key-creator code when fetching batch results**

Suppose a script calls the Claude API to stream a Message Batch's results and receives HTTP status 400. The script can inspect the body's `error.details.error_code` field, where Retrieve Message Batch results (`GET /v1/messages/batches/{message_batch_id}/results`) reports its specific codes. One string it may find there is `claude_code_key_creator_not_member`. The same status accompanies `cmek_key_disabled` and `organization_on_hold`, so the field's value is what identifies the code.